When the conversation history in a Claude Managed Agents (beta) session gets compacted to fit the context window, the event that says so is `agent.thread_context_compacted`. To display what the agent answered, read the response content blocks in `agent.message`. Forward progress during extended thinking has its own signal, which omits the thinking content itself, and that event is `agent.thinking`.